A new general manager notices that inquiries pile up on one person's desk and asks why pricing custom work takes so long. The quote-build skill in the Claude for Manufacturing plugin offers an explanation. It describes pricing a make-to-order job as two acts: building up a cost and then applying commercial judgment. Every job is priced fresh, and the skill gives this as the reason that quoting is "skilled, slow, expert work" and that the estimator is usually the bottleneck.

The skill's procedure follows the same order. It tells Claude to build the cost from material, labor, machine, setup, outside processing and tooling, drawing on the intake form, comparable prior jobs and cost history. Margin then goes on its own line. The cost basis is always shown, on an internal sheet kept apart from the customer's quote.